**What checks does my JWT have to pass before Anthropic hands back a token, and whose identity does that token carry?**

Two checks. With Workload Identity Federation, the workload's JWT is posted to `POST /v1/oauth/token` using the RFC 7523 `jwt-bearer` grant. Anthropic verifies it against the issuer's JWKS (the identity provider's public signing keys) and against the match conditions of the federation rule, the resource that binds an issuer to a service account. Both have to pass, so a correctly signed JWT whose claims don't satisfy the rule gets nothing.

On success you receive a short-lived access token of the form `sk-ant-oat01-...`. It acts on behalf of the rule's target service account, a named, non-human identity in your Anthropic organization.